**Fastest way to get Nextflow onto my machine, going by Anthropic's nextflow-development skill?**

Three commands do it in the quick install from the installation guide of the nextflow-development skill, which belongs to Anthropic's bio-research plugin:

```bash
curl -s https://get.nextflow.io | bash
mv nextflow ~/bin/
export PATH="$HOME/bin:$PATH"
```

The first line fetches the script at https://get.nextflow.io and runs it with bash. The second moves the resulting `nextflow` binary into the `~/bin/` folder. The third puts that folder on your PATH, the list of directories the shell searches for commands, so that typing `nextflow` works.